**freee plugin: the Japanese description**

The freee plugin's listing in the Claude marketplace includes a Japanese description that makes three claims. Users can complete the freee operations they wanted just by talking to Claude, they can view data in the form they want, and they can get advice. The original sentence reads: "claudeに話しかけるだけで、やりたかったfreeeの操作が完了し、あなたの見たい形でデータを見たり、アドバイスを得ることができます。" It comes right after an invitation to connect freee's various products to Claude in order to register and analyze data.